A graduate student hunting for new protein candidates has watched his genetic screen produce nothing useful, round after round. His instinct is to adjust the conditions and run it again.

Anthropic's bio-research plugin uses this kind of case, titled "Genetic Screen Hits Wall," as an illustrative example in its Decision Tree Navigation skill. Instead of endless troubleshooting, the example offers three alternatives. The first is to redo the computational analysis with a larger genome dataset. The second is to use AlphaFold models to search for similar folds. The third is to print and test a larger candidate set, because DNA synthesis is cheaper now.

The example goes with the skill's framework for branch points, which asks what is newly possible in technology and knowledge and then calls for 3 alternatives. The student would weigh such options against more troubleshooting and then decide.